**`claude_security_knowledge_document_deleted`**

`claude_security_knowledge_document_deleted` (object `ClaudeSecurityKnowledgeDocumentDeleted`) is a Claude Compliance API activity, listed by `GET /v1/compliance/activities`, that records the deletion of a knowledge document from a Claude Security scan project. It includes `actor`, `memory_id` (the deleted document, such as "mem_..."), `scan_project_id` (the project the document belonged to, such as "spj_...") and `workspace_id`. One exception affects `memory_id`: it is empty when the deletion did not return the document's ID.